# Four betas compared: which one to send for fallback credit

Fallback credit (beta) lets a retry on a fallback model redeem a token from a refused Claude request. The request that might be refused needs one of four betas and the retry needs one too, but the two can differ.

| Beta | Token fields on a refusal | Object form and `usage.fallback_credit` outcome |
| --- | --- | --- |
| `fallback-credit-2026-07-01` | Yes | Yes |
| `fallback-credit-2026-06-01` | Yes | No |
| `server-side-fallback-2026-07-01` | Yes | No |
| `server-side-fallback-2026-06-01` | Yes | No |

The two July betas each offer something that no other beta does.

`fallback-credit-2026-07-01` gives visibility. It alone enables the object form of the token field and the `usage.fallback_credit` object that reports the redemption's outcome.

`server-side-fallback-2026-07-01` gives flexibility. A token from a request that sent it allows the retry to omit `thinking`, `output_config.effort` or `output_config.task_budget` when the fallback model rejects that value. The field has to be removed, never replaced with another value. Under any other token, a rejected setting other than effort or speed leaves no valid retry, and you retry without the token.

Platform can settle the choice. The feature is in beta on the Claude API, Amazon Bedrock (bedrock-runtime included), Claude Platform on AWS, Microsoft Foundry, and Claude Models on Google Cloud in both Anthropic managed and Google managed forms. Amazon Bedrock and the Google managed offering answer `server-side-fallback-2026-07-01` with a 400 error. Those same two platforms have no workspaces, so they bind the token to your caller identity.